**Support staff read Claude's draft replies and can't tell when one is incomplete. Can I label them, ideally with the reason?**

Yes. Two Claude Messages API `stop_reason` values tell you the cause: `max_tokens` means your token limit was reached, and `model_context_window_exceeded` means the model's context window filled up. Pick a note for each and add it after the text. In Python:

```python
text = next((block.text for block in response.content if block.type == "text"), "")
if response.stop_reason in ["max_tokens", "model_context_window_exceeded"]:
    if response.stop_reason == "max_tokens":
        note = "[Response truncated due to max_tokens limit]"
    else:
        note = "[Response truncated due to context window limit]"
    text = f"{text}\n\n{note}"
```

Claude 4.5 and later models can return the second value; earlier models need the `model-context-window-exceeded-2025-08-26` beta header. If you enable Resumable Messages (beta), follow its steps for these values instead.